A dental-clinic scheduling company inherited a repository from a departed contractor. The new developer writes a single file describing an appointment-reminder agent for Claude Managed Agents and wants only that agent created, since she has not yet read the rest of the project.

The `ant` CLI's `ant apply` command (version 2.18.0 or later) syncs resource files to Claude Platform, and she should hand it the exact filename:

```sh
ant apply --dry-run -v agents/reminders.md   # show the plan, change nothing
ant apply agents/reminders.md
```

Passing `.` or a directory behaves differently. `ant apply` walks a directory to any depth and applies everything that looks like a resource, so the contractor's unread files could turn into live agents, environments or deployments. A directory argument is the right choice only when the whole tree is really meant to be applied.